Mei built a chat alert that should fire whenever her university department's admins allow or stop staff asking for new Claude integrations. It fired once, months ago. An owner has since flipped the switch off and on again, and the alert stayed silent.

Her script reads the Claude Compliance API feed, `GET /v1/compliance/activities`, and watches for a single update type in `ClaudeOrganizationSettingsUpdated` activities. That is the bug. The "Let members request connectors" switch sets `connector_requests_opted_in` only the first time it is turned on. Turning the switch off, or turning it on again, is recorded as a `disabled_admin_request_types` change, in which `enable_connector` joins or leaves the list.

The fix is to match both types in the `updates` array: `connector_requests_opted_in` for the first activation, and `disabled_admin_request_types` changes involving `enable_connector` for every toggle after it.